**Honest question: if I use my district's Claude for Teachers, can anyone at the central office read my chats? I figured admins only handled logins.**

It's possible, and admin control goes well beyond logins. In a district Claude for Teachers organization, the district's primary owner can turn on the Compliance API. With it, they can read or delete any member's chats, files, and projects.

The district's admins also decide which features, models, and connectors you can use, and they can manage members and roles. These controls belong to school and district organizations and are among the differences from an individual teacher account.